**Allowing every marketplace repository an organization owns**

When one GitHub owner hosts many Claude Code plugin marketplaces, a single allowlist line can cover them all: `{ "source": "github", "repo": "your-org/*" }` in the managed setting `strictKnownMarketplaces`. This form is the owner wildcard, available from Claude Code v2.1.223. Partial patterns do not work, so `your-org/tools-*` or `*/plugins` is discarded as invalid and allows nothing. Letter case must match on the allowlist. Any path inside a repository is accepted unless the entry specifies `path`, while `ref` is still compared exactly, so a wildcard without a ref does not cover a source with `ref: "main"`.